# Troubleshooting: "Install as app" is missing from an artifact

**Symptom:** You want to install an artifact that Claude made as a desktop app (a beta feature), but you can't find "Install as app."

**Check where you're looking.** Open the artifact in the main Claude Desktop window, then open its title menu or right-click it. If the option isn't listed, look under Details or Share. Apps aren't available on web or mobile.

**Check the version.** Claude for Mac and Claude for Windows must be 6.28899.0 or later, and Linux must be 18.19841.1 or later. To update on macOS, go to Claude > Check for Updates. On Windows, open the menu button (☰) and go to Help > Check for Updates. The beta is rolling out on Free, Pro, Max, Ultra, Team, and Enterprise plans.

**Check the organization setting.** On Team and Enterprise plans, ask an owner whether the feature is turned on. Enterprise plans have it off until an owner enables it in Organization settings > Artifacts. Team plans have it on by default, and there only the highest permission tier, full access to the computer, waits for an admin to enable it.

**Check the artifact type.** At the beta launch, three kinds can't be installed: artifacts made from a template such as Docs, Slides, or Sheets; legacy artifacts; and live artifacts from Claude Cowork.

**Check the organization type.** At launch, organizations with HIPAA-ready configurations can't use apps. In Claude for Teachers and K-12 organizations, full access isn't available, and installing apps may also be off or unavailable.

**Once the option appears,** select "Install as app" and then "Install." Claude asks for confirmation on every installation path, including an install button built into the artifact itself.